A sports-statistics site keeps its football and cricket products in separate Claude project areas. A developer wants one request that draws on material from both, and he is unsure what decides where a call lands.

Those areas are workspaces, and a single call can't span them. Every Claude API request runs in exactly one workspace and can access only the resources within it. The exception is organization-level requests, such as Admin API requests.

The key's type and scope determine the workspace. A Developer API key scoped to one workspace stays there, while a key scoped to the organization picks the workspace through a workspace ID header on each request.

These key types don't apply on two cloud platforms, where the request itself names the workspace. Claude Platform on AWS uses the `anthropic-workspace-id` header, and Claude Models on Google Cloud (Anthropic managed) uses the base URL.